An accuracy gain from a prompt change does not always come from the part of the prompt being tested. In the Claude Cookbook's latency optimization eval, published November 2, 2026, Opus 5.5 at medium effort on the Claude API scored a significant 1.2 points higher after one instruction was added to the system prompt. That instruction banned text outside tool calls, but it ended by telling the agent to fill in the recorder call's arguments exactly as the manual asks. This closing sentence, rather than the silence, may explain the improvement seen with the no-commentary instruction.